**Q: I don't want to copy from an abandoned repo. Which of Zoom's official Zoom Apps samples are still maintained?**

Two of them are marked Active by the zoom-apps-sdk skill in the partner-built Zoom plugin (anthropics/knowledge-work-plugins). The first is `zoomapps-sample-js`, a Hello World app in vanilla JS, which the skill lists as last updated Dec 2025 on Zoom Apps SDK version ^0.16.26. The second is `zoomapps-advancedsample-react`, an advanced sample built with React and Redis, listed as last updated Oct 2025 on SDK version 0.16.0. Both are in the `zoom` organization on GitHub. The dates and the Active label are the skill's record of these repositories.